Nadia's MCP server delivered every webhook event while it ran as one process. Since she scaled it to three replicas behind a load balancer, some upstream events reach no subscriber at all. Each replica only knows about the subscriptions in its own memory.

SEP-3415, the MCP Events extension (created 2026-10-05), addresses this in its GitHub example. In-memory state with a TTL is sufficient for storing webhook subscriptions on a single-process server. A horizontally scaled server needs shared state, so that any replica can match an incoming upstream event to subscriptions that were created on another replica. Redis with key TTL is the obvious fit and is what the example shows, but that choice is illustrative and not normative. Any shared store with expiry works, so Nadia can use one that her team already operates.